**Q: Any Zoom Windows Meeting SDK app can just call `StartRawRecording()` once it's in a meeting, right?**

Not every app can. According to the SDK architecture guide in the Zoom plugin (anthropics/knowledge-work-plugins), feature availability varies by SDK app type, some features need specific permissions, and recording requires a special SDK app type. Check two things first: that the recording controller exists, and that `CanStartRawRecording()` returns `SDKERR_SUCCESS`.

```cpp
IMeetingRecordingController* recordingCtrl = meetingService->GetMeetingRecordingController();
if (recordingCtrl) {
    SDKError canRecord = recordingCtrl->CanStartRawRecording();
    if (canRecord == SDKERR_SUCCESS) {
        recordingCtrl->StartRawRecording();
    } else {
        // Not available (wrong app type, insufficient permissions)
    }
}
```

Any other result means recording is unavailable, with the wrong app type or insufficient permissions as the reasons the guide gives. `meetingService` here is the top-level `IMeetingService` object.